A sales director is closing one deal that delivers a video-processing program to five broadcasters. He wants to promise only the largest of them that his company will not enforce its patent against their use of the delivered copy.

If the program is under the GNU General Public License v3.0, as FFmpeg 7.0.2 is according to THIRD_PARTY_NOTICES.md in the anthropics/skills repository, the promise cannot stay that narrow. Section 11 treats any express agreement or commitment not to enforce a patent as a "patent license." When a party, under or in connection with a single transaction or arrangement, conveys a covered work (or propagates it by procuring conveyance) and grants some recipients a patent license to use, propagate, modify or convey a specific copy, that license is automatically extended to all recipients of the covered work and works based on it.